The team behind a fitness-coaching app wrote a Python helper that pulls the model name out of each request, splices it into a Google address and adds a version string to the payload. Nobody enjoys maintaining it.

The Anthropic SDK makes the helper unnecessary on Claude Models on Google Cloud (Google managed). Requests there differ from the Messages API mainly in two ways, and the SDK takes care of both. It relocates the `model` value into the endpoint URL, and it fills in `anthropic_version` with the API version that it uses with the Claude API. The Python code simply passes a model ID, here Claude Opus 5.5:

```python
from anthropic import AnthropicVertex

client = AnthropicVertex(project_id="MY_PROJECT_ID", region="global")
message = client.messages.create(
    model="claude-opus-5-5",
    max_tokens=1024,
    messages=[{"role": "user", "content": "Plan a short stretching routine."}],
)
```